# Worked Example: Reconnection Delays in the Zoom Plugin's RTMS Bot

The Zoom plugin in Anthropic's knowledge-work-plugins GitHub repository contains an example bot for Zoom RTMS (Real-Time Media Streams). When one of the bot's WebSockets closes, its `ResilientRTMSConnection` class waits before reconnecting. By default the wait follows exponential backoff, meaning that it doubles with every attempt:

```javascript
// Exponential backoff: 2s, 4s, 8s...
const delay = this.config.reconnect_base_delay_ms
              * Math.pow(2, this.reconnectionAttempt - 1);
```

The example also shows three replacements for that formula.

```javascript
// Capped exponential (max 30s)
const delay = Math.min(
    config.reconnect_base_delay_ms * Math.pow(2, reconnectionAttempt - 1),
    30000
);

// Linear
const delay = config.reconnect_base_delay_ms * reconnectionAttempt;

// Jittered
const baseDelay = config.reconnect_base_delay_ms * Math.pow(2, reconnectionAttempt - 1);
const jitter = Math.random() * 1000;
const delay = baseDelay + jitter;
```

Suppose `reconnect_base_delay_ms` is 2000, which matches the 2s, 4s, 8s sequence in the code comment. The formulas then give these waits:

| Attempt | Exponential | Capped | Linear | Jittered |
|---|---|---|---|---|
| 1 | 2s | 2s | 2s | 2–3s |
| 2 | 4s | 4s | 4s | 4–5s |
| 3 | 8s | 8s | 6s | 8–9s |
| 4 | 16s | 16s | 8s | 16–17s |
| 5 | 32s | 30s | 10s | 32–33s |

At attempt 5 the cap first takes effect and holds the wait to 30 seconds. The jittered version adds a random 0–1000 ms, and its stated purpose is to avoid a thundering herd, in which many clients reconnect at the same instant.

Two rules govern the counter that feeds these formulas. A successful reconnect sets `reconnectionAttempt` back to 0, so the next outage begins with the shortest wait. If the counter instead climbs past `config.reconnect_max_attempts`, the class gives up and runs its `cleanup()` method to close the signaling socket and the media socket.